# How to enable HIPAA readiness on Claude Platform on AWS

HIPAA readiness is available on Claude Platform on AWS, the Anthropic-operated Claude platform accessed through an AWS account. You turn it on in the Claude Console, where you accept Anthropic's Business Associate Agreement (BAA).

**Read this first.** The setting covers your whole organization and is permanent. An administrator can't disable it afterward. It also doesn't carry over from another Anthropic organization that already has it.

1. **Check for Zero Data Retention (ZDR).** The organization must have no ZDR arrangement. If yours has one, set up a separate organization in another AWS account and carry out the remaining steps there.
2. **Accept a private offer.** The organization needs an active private offer for Claude Platform on AWS. A separate organization created in step 1 needs one too.
3. **Sign in with the Admin role.** Open the Claude Console with that role and look for the **HIPAA compliance** card, which can take a day or more to appear after the offer is accepted.
4. **Choose who receives the record.** Anthropic emails a record of acceptance to the address entered during account setup. Before accepting, you can enter one more address in the same domain. That option is unavailable when the setup address uses a public email provider.
5. **Accept the BAA.** If any workspace has a customer-managed encryption key, Anthropic might not email the record. In that case, download the BAA from the card after you accept.

When your organization doesn't meet the requirements, or the card still doesn't appear, contact your Anthropic account representative or the Anthropic sales team.